**Two of our teams each want Claude API spans from the same workspace sent to their own OpenTelemetry backend. I assumed a workspace can belong to only one destination, so do we have to pick?**

You don't have to pick. With the Claude API's beta Telemetry Destinations endpoints, several destinations can cover the same workspace. Every one of them receives that workspace's spans, on the condition that the destination is enabled. Your two teams can each register a destination covering the shared workspace, and both get its spans. The enabled condition applies to each destination separately: if one is disabled, whether by a caller or automatically by the API, it isn't receiving deliveries, while the other keeps receiving the workspace's spans as long as it stays enabled.